# Worked example: reading a usage object with one advisor call

The advisor tool, a beta feature of the Claude Messages API, lets an executor model pause and consult an advisor model. Here is the usage from a response in which `claude-opus-5-6` served as the advisor:

```json
{
  "usage": {
    "input_tokens": 1760,
    "cache_read_input_tokens": 412,
    "cache_creation_input_tokens": 0,
    "output_tokens": 531,
    "iterations": [
      {"type": "message", "input_tokens": 412, "cache_read_input_tokens": 0,
       "cache_creation_input_tokens": 0, "output_tokens": 89},
      {"type": "advisor_message", "model": "claude-opus-5-6", "input_tokens": 823,
       "cache_read_input_tokens": 0, "cache_creation_input_tokens": 0, "output_tokens": 1612},
      {"type": "message", "input_tokens": 1348, "cache_read_input_tokens": 412,
       "cache_creation_input_tokens": 0, "output_tokens": 442}
    ]
  }
}
```

**Who pays which rate.** The two `"message"` iterations belong to the executor and use its prices. The `"advisor_message"` iteration uses the prices of the model named in its `model` field.

**Where the totals come from.** Each top-level field adds up the executor iterations: 412 + 1348 = 1760 input tokens, 89 + 442 = 531 output tokens, and 0 + 412 = 412 cache-read tokens. The advisor's 823 input and 1612 output tokens are in none of these sums, since they carry a different rate.

**Why 1760 is not a prompt size.** Every executor iteration re-sends the conversation as it grows, so later inputs contain earlier outputs. The summed `input_tokens` is therefore larger than any one prompt.

**Whether 1612 is normal.** It is. Advisor output usually totals 1,400 to 1,800 tokens with thinking included, of which 400 to 700 are text. Savings arise because the cheaper executor, and not the advisor, writes the full final answer.

To compute cost, walk `usage.iterations` and price each entry by its type.